Nadia opened a fresh terminal, pasted a command from the Claude apps gateway AWS walkthrough, and noticed that it referred to `$VPC_ID`, which she had never set. She is a junior cloud engineer and wants to know what else is missing.

The walkthrough's commands read four values from the shell, and all four must be exported before continuing:

```bash
export AWS_REGION=us-east-1
export ACCOUNT_ID="$(aws sts get-caller-identity --query Account --output text)"
export VPC_ID=<your-vpc-id>
export PRIVATE_SUBNETS="<subnet-id-a> <subnet-id-b>"
```

`AWS_REGION` should be a US region where Amazon Bedrock serves the Claude models she needs, and `us-east-1` is the example. `ACCOUNT_ID` comes from the AWS CLI call shown. `PRIVATE_SUBNETS` is a quoted, space-separated pair of IDs for two private subnets in different Availability Zones.